# Letter to a new teammate: decide everything before you call the constructor

Welcome aboard. You'll soon be building instances of the browser and computer toolsets, which are in beta in Anthropic's Python and TypeScript SDKs, so here is what I wish I had known.

Options are locked at construction. Once the instance exists, none of them can be changed, so settle them up front.

We work in both languages, and the options mean the same thing in each. `configs` and `confirm` are spelled identically. The rest translate like this:

- `url_policy` becomes `urlPolicy`
- `file_policy` becomes `filePolicy`
- `tool_configs` becomes `toolConfigs`
- the `_browser_state` method becomes `browserState`

The browser class accepts all six. The computer class is leaner and accepts exactly three, which it has in common with the browser class: `configs`, `confirm` and `tool_configs` (`toolConfigs`).

Two of those names look alike. `configs` chooses which members are enabled, a member being one tool inside the toolset, such as `navigate` or `left_click`. `tool_configs` supplies fields for the toolset's entry in the request's `tools` list, so `cache_control` belongs there and never in `configs`. The third shared option, `confirm`, is the callable that approves or refuses each call.

When a browser task touches files, reach for `file_policy` (`filePolicy`). It sets the upload roots and the exposure of download paths. Don't try passing it to a desktop instance, because the computer class has no such option. The URL policy and the state report are likewise browser-only.